Quick entry in Claude Desktop on Mac starts a new chat with Claude from any application in three steps. First, double-tap the Option key, which is the default shortcut once it has been enabled. Second, type a message in the text box that appears. Third, send it by clicking the arrow icon or pressing Enter. Claude Desktop must be running, in the background if preferred, on macOS 12 or later.